An IT services firm sells Claude access to three groups of clients. Some get zero data retention (ZDR) from the firm, a few use Anthropic's Cyber Verification Program through its platform, and the rest use a general assistant. The firm's engineer must decide which groups have to be identified to Anthropic individually.

That identification is done with user profiles on Claude Platform, which let Anthropic tell one end customer's requests apart from others. The rules depend on who the requests are for:

| End customers | User profiles |
| --- | --- |
| Get ZDR from you on certain models | Required |
| Use an Anthropic program, such as the Cyber Verification Program, through your platform | Required |
| All others | Required if Anthropic has told you that your platform must use them |

The ZDR rule covers certain models only, so the engineer asks the account team whether it applies to the models offered.